**Is it true that Claude can see pictures that come back from tools on a remote MCP server now?**

Yes, in beta. Anthropic's Claude changelog announced the change on December 18, 2026. It concerns the MCP connector on the Messages API, which developers use to connect Claude to remote servers that speak the Model Context Protocol (MCP). When a tool on one of those remote servers returns an image in its result, the MCP connector passes that actual image to Claude. A tool that produces a chart, for example, can return the chart image, and Claude receives the image itself. Developers turn the beta on by sending `mcp-client-2026-11-21` as their only MCP beta header.